Claude Fable 5 and Claude Fable 5.1 are the two models on which eligible customers get zero data retention while Enterprise Frontier Safeguards (EFS) is not yet ready. Anthropic set out this interim arrangement on September 1, 2026, in the same Claude changelog entry that announced EFS, whose rollout was to start later that fall.